**Does the description in a Claude skill matter much? I figured it was just a label and wrote "helper for reports."**

It matters a great deal. Claude reads the `description` in the frontmatter of `SKILL.md` before deciding whether to load a custom skill, so it has to be specific. Do two things in it: state when the skill applies, and use the words that a person requesting that task would actually type. For example:

```yaml
description: Formats weekly status reports in the team's standard layout. Use when asked to write or format a weekly report or status update.
```

The Agent Skills site at agentskills.io has an in-depth guide to writing descriptions that trigger reliably.